In the Binder Gauntlet template statement, a declared use case from Anthropic's anthropics/life-sciences repository, the design stage of each session has three steps. The program's model reads experimental structures of a target protein domain, proposes a binding site with a stated rationale, and runs backbone-generation and sequence-design tools. The result is a set of candidate miniprotein binders of roughly 50 to 120 residues. Inputs are public Protein Data Bank entries and UniProt records and, later, the organisation's own unpublished structures of the same kinds of target.